A `text` block in a Claude Opus 5.6 structured outputs response is not always the only one, and only the last should be read as the JSON output. An earlier block can hold unfinished JSON. The SDK method `client.messages.parse()` needs care as well: in Python and TypeScript it can raise a JSON error, so code that calls it should catch parse errors.